Monitoring built on emails or status fields can miss an outage of your own bucket. The Admin API may keep reporting `status.healthy` as `true` for a bucket that no longer works, and you shouldn't count on an email to alert you. With customer-owned storage in the Enterprise Frontier Safeguards (EFS) beta, base your monitoring on whether new objects keep appearing in the Sealed Safety Data folder, `slab/`. If that check reveals a failure, your Anthropic account team should hear about it as soon as possible.